**Resetting the search count with a new conversation**

Starting a new conversation is one way to get more searches after a Claude Code session reaches its WebSearch limit, because the call count resets. The reset doesn't happen when something able to spawn subagents outlives the old conversation. A workflow that is still running is an example, and in that case the existing count carries over. The command to run at the Claude Code prompt is `/clear`.